**Project instructions and a first small task**

Project instructions are the brief that every thread in a Claude Code project starts from. They cover things like which branch to target, how a thread checks its work, and what needs your go-ahead. Write them before sending a new project a batch of work. Next, send one small piece of the real work, or start a thread that Claude suggested if it offered any. When that thread finishes, open it to see how it reports back and what it did on its branch. Projects are in public beta on Pro, Max, Ultra, Team, and Enterprise plans.